**No permission warnings on stderr with JSON output or background sessions in Claude Code**

To keep machine-read output clean, Claude Code doesn't print certain permission rule warnings on stderr in a background session or when the output format is `json` or `stream-json` (set with `--output-format`). This covers the warning about a tool name it doesn't recognize and the one about a file-path rule that file permission checks never match. Both are written to the debug log. You can capture that log at `~/.claude/debug/<session-id>.txt` by running with `--debug`.